**Cosmetic text change in `current_value`: ignore it?**

*Diffing two Compliance API Security posture responses, I see a control's `current_value` worded differently. Same setting underneath. We had accepted the risk on that control. Purely cosmetic, yes?*

Not for the accepted risk. When Anthropic rewords a control's current value, an accepted risk on that value is not in effect, even though nobody on your side changed the setting. This matters for your totals, because the `passed` rating includes controls with an accepted risk in effect, which appear with statuses such as `failed_check_accepted_risk` and `attested_accepted_risk`. Treat a reworded `current_value` as a signal: look at that entry's `status`, `rating` and `attestation` in the newest response from `GET /v1/compliance/organizations/{organization_id}/security_posture` instead of carrying the old result forward.